**How can I get Claude Code to read Word and PDF files through my own tool?**

*My repo has .docx and PDF documents, and I want their contents as markdown. If I build something custom, must I tell Claude Code to call it each time?*

Build a Model Context Protocol (MCP) server with a tool named `document_path_to_markdown` that reads PDF and Word documents and converts their contents to markdown. Register the server with Claude Code, for example:

```bash
claude mcp add documents uv run main.py
```

After that, a plain request is enough. Given "Convert the tests/fixtures/mcp_docs.docx file to markdown", Claude Code's MCP client calls your `document_path_to_markdown` tool automatically, the tool reads the document, and you get the converted content back. The request doesn't have to mention the tool's name.